**Accepted archive and delete end open runs**

An archive or delete of a Claude Managed Agents session (beta) isn't always refused when a dynamic workflow run is open. The server might accept the request and end the run, so avoid both while you still want the run's work. When an archive is accepted, each run still open ends with `result.type: "stopped"`. When a delete is accepted, no `workflow_run` event reports that the session's runs ended.